Failed requests in the minutes after a leak response on a Claude Enterprise MCP tunnel have a possible explanation: someone else may still be taking them. The exposure lasts only as long as that person's existing connections do, which is up to about 5 minutes normally and up to 1 hour during an outage of Anthropic's token check. No new connections can be added in that period. The person in question is whoever holds the connect token that an Owner just revoked.